**Questions and answers: handling and sharing information under the triage-nda checklist**

The triage-nda skill is part of the Legal plugin in Anthropic's GitHub repository anthropics/knowledge-work-plugins. Its checklist for non-disclosure agreements (NDAs) describes what a receiving party, the side that gets confidential information, should be asked to do and allowed to do.

*How carefully must the receiving party protect the information?* The skill looks for a standard of reasonable care, or at least the same care the party applies to its own confidential information.

*What limits on use and disclosure are expected?* Use should be confined to the purpose the NDA states. Disclosure should reach only those who need to know and who are bound by similar obligations.

*When does an obligation go too far?* Requirements that are impractical count as onerous. The skill's examples are encrypting all communications and maintaining physical logs.

*Who may see the information?* The NDA should permit sharing with employees who need to know, and with contractors, advisors and professional consultants who are under similar confidentiality obligations. Affiliates belong on the list if they are needed for the business purpose, and disclosure required by law or regulation should be allowed as well.

*What if legal process demands disclosure?* A carveout (an exclusion from the confidentiality duty) called legal compulsion gives the right to disclose when required by law, regulation or legal process. The disclosing party receives notice where that is legally permitted.

*What about information shared aloud?* If the NDA requires marking, the skill checks that the requirement is workable. Written marking within 30 days of oral disclosure is what it treats as standard.